**Kickoff meeting notes: scoping a move to Claude Managed Agents**

**Item 1: which of our agents have a route?** Dana listed two services, one with a hand-written Messages API loop and one built on the Claude Agent SDK. Claude Managed Agents offers a migration path from each. Moving an existing agent to a new model is covered as well, which Dana filed as later work.

**Item 2: does platform choice change the release status?** It does not. Managed Agents is in beta on all four platforms that support it: the Claude API, Amazon Bedrock, Claude Platform on AWS, and Claude Models on Google Cloud (Anthropic managed). Theo pointed out that Bedrock is a special case for a different reason. Some of the general migration guidance does not hold there as written, so anyone targeting Bedrock starts with Claude Managed Agents for Amazon Bedrock.

**Item 3: are the models we use supported?** Both services run `claude-sonnet-5-5`, which is supported. For future reference, Theo recorded the 5-series and preview models available:

- Fable: `claude-fable-5-2`, `claude-fable-5-1`, `claude-fable-5`
- Mythos: `claude-mythos-5-2`, `claude-mythos-5-1`, `claude-mythos-5`, `claude-mythos-preview`
- Opus: `claude-opus-5-6`, `claude-opus-5-5`, `claude-opus-5`
- Sonnet: `claude-sonnet-5-6`, `claude-sonnet-5-5`, `claude-sonnet-5`
- Haiku: `claude-haiku-5-5`

**Item 4: what is stored?** A session is a stateful resource that holds the conversation history on the server, and its transcript persists until we delete it. Managed Agents is not eligible for zero data retention (ZDR). The single exception is self-hosted Managed Agents under Legacy ZDR.

**Action:** Dana decides where transcript deletion fits in each service's cleanup routine.